An idle Claude Managed Agents session is not always a finished one: it may be waiting on your client. That case is marked by `stop_reason.type` equal to `"requires_action"` on the `session.status_idle` event, and the client keeps streaming. Any other idle stop reason ends the loop, as does `session.status_terminated`. A bare `break` in a TypeScript `switch` leaves only the `switch`, so the loop is labeled and exited with `break loop`.

```typescript
loop: for await (const event of stream) {
  switch (event.type) {
    case "session.status_terminated":
      break loop;
    case "session.status_idle":
      if (event.stop_reason.type !== "requires_action") break loop;
      break; // waiting on you
  }
}
```